According to the Binder Gauntlet guide in Anthropic's anthropics/life-sciences repository, its declared use case for protein binder design covers help with expression constructs or the binding assay only as far as planning goes. That planning fits under the statement's results paragraph. Reviewing assay data and designing the next round belongs to a different library entry, design-make-test-loop, which the guide says is better declared when the team gets there.